After running `/call-summary` from the Sales plugin in Claude Cowork, a customer insights analyst spent the session correcting the result: renaming themes to the team's vocabulary, splitting customers by segment, reshaping the brief. He saved those corrections in a notes file to paste in again next time.

The notes file isn't needed, because a Cowork plugin skill is a starting point meant to be customized with a person's own practices and expertise. At the end of the task he can prompt Cowork with:

```
Make what we've done in this task so far into a skill, or edit the /call-summary skill with my feedback.
```

A few minutes of conversation is enough. From then on the skill, which clusters call transcripts into themes with counts and quotes, runs with his standards.